Around the clock, a parking-garage operator's help line sends Claude the same long rate-and-rules system prompt about once a minute. A new engineer proposes paying for hour-long storage on the theory that it must be faster and more dependable.

For this traffic the switch is unnecessary. Claude's default 5-minute prompt cache keeps refreshing at no additional charge when a prompt is sent at a regular cadence of more than once every 5 minutes. The 1-hour cache (`"ttl": "1h"`) costs extra.

Speed is no argument either, because the 5-minute and 1-hour caches behave the same with respect to latency. Improved time-to-first-token, the delay before a reply begins, is generally seen on long documents.

The Messages API request can keep its plain marker on the system block:

```json
"cache_control": {"type": "ephemeral"}
```

The 1-hour option becomes relevant if the gaps grow beyond 5 minutes while staying under an hour.